World Wide Technology's Claude quoting automations include built-in validation of the bill of materials, which is the list of hardware and software in a configuration. Anthropic's case study says the validation confirms that the list matches what the customer asked for and carries the correct pricing from WWT's vendors. Greg Schloemann, VP in WWT's AI Transformation Office, said that automating routine quotes frees advisors to focus on complex, high-value work and to spend more time supporting sellers and customers.